A Go service that moderates comments for a sports forum stops compiling after one developer adds a file for calling Claude through Google Cloud. The new file's Anthropic import contains `/v2`, and the older files' imports do not.

The Go SDK has two module paths, and mixing them doesn't compile. For Claude Models on Google Cloud (Anthropic managed), the Anthropic-operated API reached through a Google Cloud project, the standard route is `go get github.com/anthropics/anthropic-sdk-go/v2` with this beta client:

```go
import "github.com/anthropics/anthropic-sdk-go/v2/googlecloud"

client, err := googlecloud.NewClient(ctx, googlecloud.ClientConfig{})
```

`NewClient` hands back a `*googlecloud.Client` plus an error. A project that remains on the bare path runs `go get github.com/anthropics/anthropic-sdk-go`, needs v1.83.0 or later, and imports `github.com/anthropics/anthropic-sdk-go/googlecloud`. The forum team fixes the build by choosing either path and applying it to every import.